**Q: Our homegrown HTTP client serializes unset fields as `null`. I figured that's harmless inside `fallbacks` entries. Is it?**

Under the `server-side-fallback-2026-07-01` beta on the Claude API, it changes behavior. Normally an entry that omits `thinking`, `speed`, `output_config.effort` or `output_config.task_budget` takes the request's value when the fallback model supports it. A `null` on the entry skips that step, and the attempt gets the model's default instead. A client that emits `null` for unset fields therefore clears these settings on every entry.

The exception is `max_tokens`, where `null` is treated as not set. The SDK avoids the problem because it omits unset fields. Make your serializer omit them too, and send `null` only when you deliberately want the fallback model's default.